# How to stream thinking titles with the Python SDK

Thinking titles, a beta feature of the Claude Messages API, are short status lines that report what Claude is working on as it thinks. This guide prints them, followed by the answer, using the Anthropic Python SDK and Claude Opus 5.6.

**Step 1: open a beta stream.** Call `client.beta.messages.stream` and list `thinking-display-titles-2026-12-01` in `betas`. The beta must accompany each request; a request that asks for `"titles"` without it fails with a 400 error.

**Step 2: select the display.** Pass `"display": "titles"` in the `thinking` object.

**Step 3: handle the two event types.** Events of type `"thinking"` carry titles in `event.thinking`, and events of type `"text"` carry the answer in `event.text`.

```python
client = anthropic.Anthropic()

with client.beta.messages.stream(
    model="claude-opus-5-6",
    max_tokens=16000,
    betas=["thinking-display-titles-2026-12-01"],
    thinking={"type": "adaptive", "display": "titles"},
    messages=[
        {
            "role": "user",
            "content": "In five steps, plan a no-downtime move of a 2 TB orders table.",
        }
    ],
) as stream:
    for event in stream:
        match event.type:
            case "thinking":
                print(event.thinking, end="", flush=True)
            case "text":
                print(event.text, end="", flush=True)
```

The `end=""` argument suits titles because every title already finishes with a newline. On the wire, each one is a separate `thinking_delta` within a `content_block_delta` event. Some of these deltas hold an empty `thinking` string. Printing an empty string changes nothing in a terminal, but a graphical status line should ignore those events and keep showing the most recent title.

Streaming is essential to the pattern. A request that doesn't stream can't get titles, and the API then handles `"titles"` as `"omitted"`.